In Managed Agents on Claude Platform, the agent toolset's `web_fetch` entry is the place to restrict the web fetch tool, which retrieves webpages and PDF documents. Two kinds of restriction go on it: domain lists, which filter fetches by domain, and `max_content_tokens`, which guards against fetching content so large that it consumes excessive tokens. One rule applies to the domain lists in Managed Agents: they must not contain paths. The entry does not take `max_uses`, `citations` or `cache_control`.